**`organization_ids` by language**

`organization_ids` is the Usage and Cost Analytics API parameter to set when a parent organization's request by project (beta) returns `400` because one of the organizations it reads has no access to project tags. Put the other organizations in it. Doing so doesn't lift the other rules for parent organizations.

| Client | Name |
| --- | --- |
| curl | `organization_ids[]` |
| Java | `organizationIds` |
| PHP | `organizationIDs` |
| C# | `OrganizationIds` |
| Go | `OrganizationIDs` |